A programmer at a sports data company wants his Claude Code plugin to keep an open two-way line to a scores service, with as little delay as possible. The plugin-dev toolkit's reference on MCP (Model Context Protocol) server types describes the WebSocket type as real-time bidirectional communication, best for streaming and low-latency applications.

He sets `"type": "ws"` and gives a `wss://` URL (this address is an example):

```json
{
  "realtime": {
    "type": "ws",
    "url": "wss://mcp.example.com/ws"
  }
}
```

If the service requires credentials, they go in `headers`:

```json
{
  "realtime": {
    "type": "ws",
    "url": "wss://mcp.example.com/ws",
    "headers": {
      "Authorization": "Bearer ${TOKEN}",
      "X-Client-ID": "${CLIENT_ID}"
    }
  }
}
```

The type value is `ws`, while the URL scheme is the secure `wss`.